The team behind a city-council minutes summarizer forwards token-renewal errors to a chat channel and wants each alert to say which town is affected and what went wrong.

Anthropic's Python refresh sample for Linked billing (Claude Platform OAuth, in beta) already puts both in the `RefreshOnHoldError` message. It begins "Connection {connection_id} is on hold." and continues with one cause:

- the stored hold reason, on later calls for a held connection
- "A refresh got no usable answer."
- "Two refreshes got no answer."
- "The second refresh failed."
- "The refresh returned invalid_grant."
- "The refresh succeeded, but the new tokens could not be saved."

Forwarding the message text is enough for the alert. Whichever cause appears, the refresh token must not be sent again, because that can end the customer's link. Don't catch the error in order to retry. In the last case, the error's `new_tokens` holds the tokens to store.